**`plugin_limit_exceeded` from the Claude Tag API. Meaning?**

Your update adds an entry, and the resulting list would hold more distinct entries than the limit allows. The beta Claude Tag organization API returns this code with HTTP status 400. Both conditions are part of its definition: the update has to add an entry, and the count that matters is the number of distinct entries. The details object is `BetaPluginLimitExceededErrorDetails`, which carries only the code itself:

```json
{"error_code": "plugin_limit_exceeded"}
```

A separate 400 error, `plugin_not_available`, covers the case where an update adds a Plugin that is not available to the organization.